**Is Claude Sonnet 5 about to disappear?**

A two-person team runs a recipe-scaling app whose backend calls the Claude API with the model ID `claude-sonnet-5`. One of them notices the word "legacy" next to the model's name and proposes cancelling the month's feature work for an emergency switch.

The emergency is not needed. Claude Sonnet 5 was released on June 30, 2026, and its lifecycle status is Active (legacy). The model is still available, so the app can keep using `claude-sonnet-5`. Its retirement date is not sooner than June 30, 2027, which is one year after release.

The legacy label does carry a message: Claude Sonnet 5 is no longer the current Sonnet model. Claude Sonnet 5.6 holds that place, and Anthropic suggests that users consider migrating to it. The team can schedule that move as ordinary planned work, using June 30, 2027 as the earliest possible retirement date.